**Q: What has to exist on the identity side before I can enable programmatic access for a Claude Platform MCP tunnel? Our stack runs on Kubernetes.**

Start with an issuer and a rule from Workload Identity Federation. MCP tunnels are in research preview.

First, register an OIDC issuer for the identity provider your tunnel stack presents tokens from. A Kubernetes cluster qualifies, as do AWS IAM, Google Cloud and GitHub Actions. If your organization has none, add it on the **Issuers** tab of the Workload identity page (`platform.claude.com/keys/workload-identity`) in the Claude Console.

Second, you need a federation rule with the `workspace:manage_tunnels` scope. It doesn't have to exist in advance: turning on **Set up programmatic access** reveals a **Federation rule** picker, where you select an existing rule with that scope or click **Create federation rule**. The rule's service account must also be added to the tunnel's workspace.